**Effects of Revoke API Key on a key's status**

Revoke API Key is the Claude API's beta organization endpoint at `POST /v1/organizations/api_keys/{api_key_id}/revoke`. Calling it has two effects on the targeted key. First, the key's `status` field becomes `archived`. Second, requests that use the key are refused from then on. Neither effect can be undone. A 5xx error is the exception to watch: the key might still work, and the request should be sent again.